**The Cowork feature that was retired**

Cowork's features are available from any conversation in the unified Claude experience, apart from a short list of exceptions, and connectors, skills, artifacts, and files carry over for people who used Claude Cowork before. Among the exceptions, one feature has been retired outright: Dispatch. Someone looking for it in the shared chat and Cowork conversation won't find it, whether on a Pro, Max, or Ultra plan or in a Team or Enterprise organization with **Chat and Cowork unified** on.